An esports tournament bot has grown over three seasons into a tangle of history-handling code. After a switch to Claude Haiku 5.5, organizers notice it losing its earlier reasoning about brackets, and the maintainer wants a structured way through rather than guesswork.

Claude Haiku 5.5 has preserved thinking, so edits to earlier turns invalidate later `thinking` blocks. For a harness that already exists, the fitting tool is:

```
/claude-api preserved-thinking-migration
```

It is a scan, measure, fix, re-measure workflow, run in order. Step 0 sets the scope, the quality bar and a baseline to compare against. Step 4 closes with two deliverables: the break profile and the changes. Along the way it presents the ranked causes and the measured result of each fix, so the maintainer sees what every change achieved.